# Design note: intended and actual starting state in embedding-based tool search

**Background.** Sending every tool definition up front uses context window, adds latency and cost, and becomes impractical beyond about 100 tools. The Claude Cookbook recipe "Tool search with embeddings" (November 24, 2025) addresses this with `tool_search`, a tool that Claude calls with a natural language query when it needs a capability. The application performs the search with semantic embeddings.

**Intended design.** At the outset Claude has `tool_search` alone. A call to it triggers semantic search in the application, which sends back the tools that match. Claude may use those tools at once, and whenever it calls one, the application carries out the execution. This continues until Claude produces its final answer.

**Sample implementation.** Every turn of the recipe's Python loop issues this request, with `MODEL` set to `"claude-sonnet-5-5"`:

```python
response = claude_client.messages.create(
    model=MODEL,
    max_tokens=1024,
    tools=TOOL_LIBRARY + [TOOL_SEARCH_DEFINITION],
    messages=messages,
    extra_headers={"anthropic-beta": "advanced-tool-use-2025-11-20"},
)
```

`TOOL_LIBRARY` is the full list of application tools, `TOOL_SEARCH_DEFINITION` describes the search tool, and `messages` is the conversation history. The `anthropic-beta` header enables tool definitions in tool results, so the pattern depends on a beta feature.

**The gap.** The first step of the design says that only the search tool is available, yet the `tools` argument concatenates the complete library with the search definition on each request. The recipe's printed weather example shows `get_weather` being invoked on turn 1 with no search before it.

**What to take from each.** The five-step description states the goal of the pattern, while the code shows the exact arguments the sample sends. A team adapting the recipe should inspect the `tools` argument directly and not assume from the description that the library is held back.